**Protecting Claude Science work stored on a Windows drive under WSL**

A data folder kept on a Windows drive is unusable to Claude Science running under WSL (Windows Subsystem for Linux), and the app reports this as `The database is on /mnt/*`. When needed work is inside, leave the folder in place and keep the database, whatever the error suggests. Any Windows copy of the app should be quit through its notification-area icon. The entire folder then gets copied to a safe place ahead of the next start, and Claude support should be contacted. Access to this closed desktop app stopped December 16, 2026 (Enterprise: January 8, 2027).